The monthly bill for a parts-sourcing agent keeps climbing. The agent runs on the Claude API, compares supplier catalogs over about 40 turns per job, and its owner wants to know which fix to try before any other.

Prompt caching comes first. Each turn resends the system prompt, tool definitions and all prior turns, so task cost grows with roughly the square of turn count. Caching leaves the resending in place but bills already-cached content at the model's cache-read rate, a small fraction of base input.

In Anthropic's measurements, no other single lever saved as much, on any model or benchmark tested. At high hit rates, agent-loop cost fell several-fold. That figure is directional and depends on the hit rate, so the owner should check it on the project's own traffic. Caching does not lower output quality, and it stays on permanently.